# Design note: what the application supplies to a Managed Agents session in Rust

A Rust integration with Claude Managed Agents (beta) contributes in two places: settings passed when a session is created, and functions called while the session's events stream in over SSE (server-sent events).

## Settings at creation

`SessionCreateParams` carries the settings. This design enables async tools and sets a spending cap, called a budget:

```rust
let cap = BetaMonetaryAmount::builder().amount("2500").currency(BetaCurrency::Usd).build();
let params = SessionCreateParams::builder()
    .agent(&agent_id)
    .environment_id(&environment_id)
    .build()
    .async_tools(BetaManagedAgentsSessionAsyncToolsParams::enabled())
    .budget(BetaManagedAgentsBudget::limit(cap));
let session = client.beta().sessions().create(params).await?;
```

The `.async_tools(...)` line, given `BetaManagedAgentsSessionAsyncToolsParams::enabled()`, is what switches async tools on. The `"2500"` is in cents and equals $25.00. Once the `create` call resolves, `session.id` is available for streaming that session's events.

## Functions at run time

Two functions are written by the application itself. `run_custom_tool` executes a custom tool, and `approve` rules on a tool call that has paused for approval. Each is passed the name of the tool together with its input, typed as `serde_json::Value`, so the project needs that crate:

```sh
cargo add serde_json
```

What `approve` does internally is a design choice with two accepted shapes. It can put the question to a person, or it can evaluate a rule that the developer has defined. For runs that nobody watches, it denies paused calls, and in no deployment does it allow every one of them.